**Can I `import()` an npm package or run a shell command directly inside a Claude Code workflow script?**

Neither is possible. A dynamic workflow script is plain JavaScript whose job is coordinating subagents. It has no direct access to the filesystem or the shell; the agents it spawns are the ones that read files, write files, and run commands. Module loading is also ruled out, and a script containing `import()` fails before the run even starts.

Hand that work to an agent by describing it in the task you pass to `agent()`, which spawns one subagent:

```javascript
const report = await agent('Run tsc --noEmit and list the reported errors.')
```

Anything that needs a library goes in an agent's task the same way.